A frontend developer named Tomás spends hours in one Claude Code session, pasting screenshots of layout bugs. He once tried to retitle the session while Claude was busy, saw nothing happen, and got into the habit of waiting until Claude went idle.

That wait became unnecessary with Claude Code 2.1.70 (March 6, 2026). The release made `/rename` work while Claude is processing; earlier, the command was silently queued.

His screenshots were touched by a second change in that version. Compaction is the step that condenses a conversation into a summary, using a request to a summarizer. Version 2.1.70 changed compaction to preserve images in that summarizer request, which allows the prompt cache to be reused and makes compaction faster and cheaper. Tomás can confirm which version he has installed with `claude --version`.